**Leave the output limit alone between continuations**

A tutoring startup writes full lesson plans with `claude-sonnet-5` from a Go backend on Claude Models on Google Cloud (Google managed). It uses prompt caching for a shared curriculum. When a plan gets cut off, the developer's helper doubles the output limit before asking for the rest.

The team is adopting Resumable Messages (beta, header `resumption-2026-10-08`), where a resumption token lets a later request continue a paused turn. A resuming request may generally change `max_tokens`, but here the doubling should go. With prompt caching on this platform through the Python, Go, Java, or PHP SDK, keep `max_tokens` identical for the whole turn. Doing so replaces the rule of ordering the body so that `messages` precedes `resumption` and other changing top-level fields.

In Go the field is `MaxTokens`. Python uses `max_tokens`, PHP uses `maxTokens`, and Java uses `.maxTokens()`.